A request can succeed with `cache_control` set and still cache nothing. The Claude API silently skips prompt caching for a prompt shorter than the model's minimum, so no exception signals the problem. The way to detect it is to inspect two counters in the response's `usage`: if both are 0, the prompt went uncached and is probably too short. Those counters are `cache_read_input_tokens` and `cache_creation_input_tokens`, spelled `CacheReadInputTokens`/`CacheCreationInputTokens` in Go and C#, and `cacheReadInputTokens`/`cacheCreationInputTokens` in PHP and Java.